**A comparison that has to start from the session**

A back end might keep pending sign-ins in a table and fetch a row using the value in the incoming URL. In Sign in with Claude (beta), that design is unsafe: a link forwarded from another person can sign your user in as someone else. The safe design reads the expected value from the session of the browser that delivers the callback, where it was saved when that browser was sent to `auth.claude.com`. The sign-in continues only when the saved value matches the callback parameter `state`.